To prevent people on standard Claude Desktop from configuring their own in-app inference provider or using the Claude API account sign-in, an administrator needs a managed profile with `deploymentMode` set to `1p`. That profile should carry `forceLoginOrgUUID` as well, since devices with that deployment mode fall outside the Enterprise Admin Console's block on other accounts. The console control can't close either route by itself: both remain available with only **Block other accounts after a member signs in** turned on.